A product that wants version 5.6 of both Opus and Sonnet to finish long answers across several Messages API requests can rule out the two Bedrock offerings. The Resumable Messages beta lists for Amazon Bedrock and Amazon Bedrock (bedrock-runtime) contain neither model. Microsoft Foundry (hosted on Azure) gets halfway, since it names Claude Sonnet 5.6 and omits Claude Opus 5.6. Of these four platforms, only Claude Platform on AWS includes the pair.